Knowing whether a lever tends to lower a Claude API bill, and by approximately how much, helps in ranking what to try. It does not tell a project what it will actually save, because nothing in such an estimate is guaranteed for a specific workload. The estimates should be presented as directional until the project's own validation loop confirms them. Their origin is Anthropic's published runs.